The single agent loop kit, Anthropic's starter for moving a multi-agent system toward one agent loop, follows three stages. Measure means finding the evals that already exist, filling the gaps, and scoring the system as it is today; when there are none, the kit builds one with the user. Combine means merging the subagents that always run together. Fold means turning each remaining subagent into a skill and tools in the main agent, one at a time, and comparing. Subagents that earn their own context are kept and called as tools.